Wrong pictures keep coming back in a pharmacy-inventory bot that works a supplier's website and a desktop stock program together. Asked for a view of the web page, its router sometimes captures the desktop, because the router looks only at the tool's name.

The computer use and browser use client toolsets (`computer_toolset_20260801`, `browser_toolset_20260801`) share member names such as `screenshot`, and a custom tool might share a member's name too. Each member's `tool_use` block carries `toolset_name`, so the router should dispatch on the `toolset_name` and `name` pair. In Python, with the application's own handler functions:

```python
handlers = {
    ("computer", "screenshot"): capture_desktop,
    ("browser", "screenshot"): capture_page,
}
handler = handlers[(block["toolset_name"], block["name"])]
```

Order matters as well. Several member calls in one Messages API turn form a batch action, and the application runs them in order.